`all`, as the value of Claude Desktop's `remoteFileDownloads` key (Claude Desktop 5.1231.0 or later), lets users download files of any size from an SSH host or a Code session in WSL, in any type that Claude Desktop doesn't refuse. It carries a risk. Where Claude Desktop is the only program on a device that can reach the host, `all` gives users a way to take files off that host in bulk. On such devices, set the key to `limited` in a place where users can't change it.